During an all-day data-cleaning job, an analyst at a furniture retailer wonders whether the agent condensed its earlier conversation at some point, and how often it called the model. Her colleague Omar has only wall-clock guesses to offer.

The beta Stream Events endpoint for Managed Agents sessions in the Claude API, `GET /v1/sessions/{session_id}/events/stream`, marks these moments with three events:

- `agent.thread_context_compacted` indicates that context compaction, meaning summarization, occurred during the session.
- `span.model_request_start` is emitted when the agent initiates a model request.
- `span.model_request_end` is emitted when a model request completes.

The compaction event and the start event each carry an `id` and a date-time `processed_at`. Omar can record those timestamps to show when summarization was processed, and he can count the start events to see how many model requests the agent began.